Subagents of the main conversation always run in the background in the Claude Code desktop app and in VS Code as of version 2.1.302. The terminal already worked that way, and before the change those two surfaces let Claude choose. The release treats nested calls differently: a subagent's own Agent calls now run in the foreground by default in `claude -p`, the Agent SDK, the desktop app and VS Code.